**Q: My understanding is that allowing a named host on a Claude Tag Bundle doesn't open up every HTTP method, and that a block isn't necessarily final. Have I got that right?**

You have, on both points. A Bundle Domain is an entry, created with the beta endpoint `POST /v1/organizations/claude_tag/bundles/{bundle_id}/domains`, that allows or blocks requests in the sessions that can use a Bundle.

Allowing a named host covers only `GET`, `HEAD` and `OPTIONS` by default. It also stops other methods that only the environment allowed, so an allow entry can narrow what sessions could previously do.

Bundles are attached to Slack channels or Slack workspaces, and a Bundle attached closer to the channel can override a block.